Message threads are what the Claude SDK tool runner (beta) uses by default wherever threads are available. A thread restricts edits: the system prompt, the tools and the fixed parameters can't be changed on it. For that reason, an edit to something the runner has already sent can fail. Creating the runner without a thread lifts this limit.